**`mcpdo tools/call --load` on an open connection**

mcpdo, one of the three front ends for MCP Inspector load testing, runs `tools/call --load` against an open connection, inside the daemon. The command below load-tests the `search` tool on the connection `@my-server`, with 20 calls in flight for 30 seconds:

```bash
mcpdo @my-server tools/call search query:=mcp --load --load-concurrency 20 --load-duration 30
```

The tool name follows `tools/call` directly, and the argument is written `query:=mcp`.